An incident response lead likes the idea of letting analysts ask questions of the logs in plain English instead of writing queries. His concern is review: after an investigation, can he check what the AI actually looked at?

Anthropic describes its own practice on both points. According to Cybersecurity Lead Michael Moore, writing in "Seven security projects for defenders to start now" on December 18, 2026, human analysts at Anthropic can query all security-critical logs in natural language. Each investigation can also be audited for exactly what Claude examined.

Moore offers this within his first project, building observability that agents can use, alongside advice to give each agent its own identity and only the sources it needs. For the response lead, Anthropic's setup pairs the two things he wants: analysts ask in natural language, and a reviewer can later audit what Claude examined.